**Tightening access stopped charges for one group**

A construction-estimating product decides that its back end should no longer be able to charge contractors on its own authority, and an admin changes the matching setting. Newer contractors keep paying as before, but billing for the original ones stops.

The setting is operator-only authentication in Linked billing, a beta feature of Claude Platform OAuth through which customers pay for Claude usage from their own Claude organization. With it turned off, only customers' own access tokens can bill. Contractors who approved nothing but the deprecated scope `org:billing_attribution` have no such token; they were billed solely as the operator service account, the back end's identity.

Upgrade these customers before turning the setting off. Enable `billing:attribution` and **Offline access** on the **Permissions** tab in the Claude Console, confirm the app's default workspace, and have each contractor approve again with `billing:attribution offline_access`.